**Q: Per-user bootstrap for the Claude Office add-in: `access_policies` goes in as real JSON, not a quoted string, correct?**

Correct. Bootstrap is an endpoint that you host and point the add-in at for per-user MCP servers, skills or dynamic config, and the claude-for-msft-365-install plugin has a command for it, `/claude-for-msft-365-install:bootstrap`. An admin who uses it puts the same `access_policies` array of allow/deny statements into the bootstrap configuration as a native JSON value rather than as a string. The statements themselves don't change. An array that denies response feedback (thumbs up / down) goes in as the array itself, with no surrounding quotes:

```json
[{ "effect": "deny", "action": "thumbs" }]
```